Manual credential provisioning, also called the manual flow, is the mode for MCP tunnels on Claude Platform (research preview) in which no setup component runs. You copy the tunnel token from the Claude Console. You generate a CA and a server certificate yourself, for example with `openssl`, and register the CA in the Console. Finally you supply the token and the certificate as secrets to the tunnel stack, the proxy and cloudflared containers in your network.